**Section 8.3.9 Reporting of Pregnancy in Anthropic's clinical trial protocol skill**

Section 8.3.9 of Anthropic's clinical trial protocol skill covers pregnancies in female participants and in partners of male participants. Each is reported to the sponsor within 24 hours of awareness, on a form giving the estimated date of conception, the estimated due date and the pregnancy test result. Women of childbearing potential (WOCBP) have a serum β-hCG test at screening and urine pregnancy tests at subsequent visits. Once a pregnancy is confirmed, the study intervention is discontinued immediately and no further doses are administered.